When Claude Fable 5.2 writes replies that run too long, too short, or in the wrong tone, the place to fix it is the prompt. For example, a developer who wants brief answers should ask for brief answers in the instructions. Lowering the effort level, the setting that governs thinking and token use, will not do much here, because assistant response length barely changes with effort.